A veterinary practice's front-desk assistant on Amazon Bedrock has so many tools that its developer wrote a keyword filter to guess which ones to send with each request. The filter often guesses wrong.

Tool search, one of Claude's server-side tools, fits this problem. It is generally available (GA) on the Claude API, Claude Platform on AWS, Amazon Bedrock, Google Cloud Vertex AI and Microsoft Foundry. On Bedrock's `bedrock-runtime` endpoint, tool search works through the InvokeModel API only, so calls written against Converse have to move to InvokeModel first.

The developer should not expect the other server-side tools on Bedrock. Web search, web fetch, code execution and the advisor tool are all unsupported there, which leaves tool search as the only one of the five that Bedrock offers. The advisor tool reaches the fewest platforms: it is in beta, on the Claude API and Claude Platform on AWS only.